**Link status is the customer's to change**

In Linked billing, a connection ties a customer's Claude organization to a user profile in the platform's organization, and either side can end it. Linked billing belongs to Claude Platform OAuth, a Beta Service whose behavior can change and which might not be suitable for production use. The customer ends a connection from the Linked platforms page, at any time, and Anthropic sends the app no notice. A stored `connection_id` therefore shows only that the customer was once linked.

An app chooses when it learns of the change, and there are three moments to pick from.

The reactive moment comes when a request is refused. The app finds the cause of the refusal and checks whether the customer is still linked. The preventive moment comes when the customer starts something in the product that bills them, and the app checks first. The periodic moment is a scheduled job that checks every customer and keeps the product's view of who's linked up to date. Frequency is a trade: a shorter interval surfaces an unlink sooner and takes more requests.

Current status also matters when a customer wants to be billed through another of their Claude organizations. As long as the link is active, the approval page lists only the organization that's already linked. The app must unlink the customer and then send them to approve again with the same user profile and scope. If a check shows that the customer has already unlinked the app on their Linked platforms page, the app can go straight to the new approval.